Mei is a data engineer loading Claude Security events into a warehouse table. She declared one column as a non-null enum of "owner" and "member", and rows about changed repository scan settings keep failing to insert.

Her column holds `access_via` from the `claude_security_scan_project_asset_updated` activity. The Claude Compliance API returns that activity from `GET /v1/compliance/activities` when a repository's branch, directories or other scan settings change in a scan project. The field has six possible values:

- `"member"`
- `"organization_admin"`
- `"organization_capability"`
- `"organization_share"`
- `"owner"`
- `"unspecified"`

It is also optional and nullable, so an activity may omit it or carry `null`. Mei's fix is to widen the enum to all six strings and let the column accept nulls, mapping a missing `access_via` to null on load.